**On Bedrock and Google Cloud, which API's refusal format do I code against?**

*We reach Claude through Amazon Bedrock today, and Google Cloud may follow. I've seen refusals described in terms of both message events and session events. Which applies to us?*

The message events. On Amazon Bedrock, Amazon Bedrock (bedrock-runtime), Claude Models on Google Cloud (both Anthropic managed and Google managed) and Microsoft Foundry, the only API listed with streaming refusal support is the Messages API, where it's Available for all models. A streaming refusal there means that a safety classifier stopped the response, and the stream ends with `stop_reason` `"refusal"`.

The session-event description belongs to Managed Agents, whose refusal support is in beta and listed only for the Claude API and Claude Platform on AWS.